Conditional Access policies that require a managed device can be satisfied when sign-in goes through the operating system's Microsoft account broker, an option on Windows and macOS. Third-party (3P) deployments of Claude Desktop gained that choice for identity-provider sign-in on 2026-08-04, in version 1.25927.0. For gateway credentials the key is `inferenceGatewayOidcAuthFlow`, and for Vertex workforce-identity credentials it is `inferenceVertexWorkforceAuthFlow`. An administrator who sets neither key keeps sign-in in the system browser.